Owen leads engineering at a travel startup and is drafting a checklist for moving everyone onto the company proxy. The terminal works, and he wants to know where else his people might be running Claude Code.

The Claude Code CLI reads LLM gateway variables, such as `ANTHROPIC_BASE_URL` and `ANTHROPIC_AUTH_TOKEN`, from the shell or from a settings file. The other surfaces for his checklist are:

* the VS Code extension
* the desktop app
* GitHub Actions
* the Agent SDK
* the cloud surfaces, such as Claude Tag and the web

Configuration differs between them. The VS Code extension takes gateway variables in its `claudeCode.environmentVariables` setting, and the Claude desktop app reads gateway routing from its third-party inference configuration.